**Customers who paid by check or ACH but still look overdue**

Someone who has already paid by check or ACH transfer can remain listed as overdue in accounts receivable, and a PayPal lookup will not reveal the payment, since it sees PayPal payments alone. The summary caveat for this case reads "PayPal history only — check/ACH payments not verified", and the business owner gets to confirm before sending. Claude receives these instructions from invoice-chase, a skill in Anthropic's small-business plugin.